A technical writer, Sofia, is packaging release-note instructions for agents that use her team's Model Context Protocol (MCP) server. She has been cramming a style reference, a helper script, sample notes and a template into one long Markdown file, believing that only a single file is allowed.

The MCP Skills Extension proposal (SEP-2640, created 2026-04-23) allows more. A skill is a directory of agent workflow instructions, and `SKILL.md` at its root is the one file it must have. Beyond that, a skill MAY hold further files and subdirectories, such as references, scripts, examples and assets. Sofia can keep the core workflow in `SKILL.md` and move the style guide, script, samples and template into files or subdirectories of their own. Each file is then exposed as a separate MCP resource. These extras are optional.